The performance-report skill in Anthropic's Marketing plugin reserves its broadest reviews for the two longest intervals of its continuous optimization cadence, a schedule of recurring marketing tasks. Monthly, it recommends a full performance review, identifying new optimization opportunities and updating forecasts. Quarterly, it recommends a strategic review covering channel mix, budget allocation and targeting strategy.